**Q: A meeting I already created through the Zoom API needs a new time, and I want to switch on cloud recording too. Which call changes an existing meeting?**

A: Use `PATCH https://api.zoom.us/v2/meetings/{meetingId}`. In the Meeting Automation guide of the Zoom plugin, which is in Anthropic's knowledge-work-plugins repository, the update example changes `topic`, `start_time`, `duration` and a `settings` object. The settings it covers are `host_video`, `participant_video`, `join_before_host`, `waiting_room`, `mute_upon_entry` and `auto_recording`. That last field takes `'local'`, `'cloud'` or `'none'`, so cloud recording means `'cloud'`. A call for your two changes would look like this:

```javascript
await axios.patch(
  `https://api.zoom.us/v2/meetings/${meetingId}`,
  {
    start_time: updates.startTime,
    settings: {
      auto_recording: 'cloud'
    }
  },
  { headers: { 'Authorization': `Bearer ${accessToken}` }}
);
```